Keeping AI systems transparent, reliable, and aligned to their intended purpose is the aim behind four practices that KPMG's Todd Lohr listed in his November 23, 2026 interview with Anthropic: rigorous testing, ongoing monitoring, human oversight, and independent assurance. Lohr, who is KPMG US Vice Chair and Head of Client Technology & Innovation, tied them to KPMG's Trusted AI framework, which he said is foundational to innovation at the firm.